**Who pays and who authenticates on a customer-billed request**

When an app calls `/v1/messages` or `/v1/chat/completions` with the access token of a Claude Platform OAuth (beta) billing connection, the charge goes to the customer behind that connection. The identity on the request belongs to the app: it is the app's operator service account. The token isn't a general Claude API credential, since endpoints outside a documented list refuse it. Its requests run in the app's default workspace, and the API's name for that setting is `connection_token_workspace_id`.